# Worked Example: An MCP Interest Group's Charter, From First Draft to First Amendment

Suppose a hypothetical Model Context Protocol (MCP) interest group named "example" needs a charter, the document that describes the group. The group has already been sponsored under "Forming a group", which is the precondition for submitting one.

**Choosing a model.** Two existing charters serve as filled-in examples of the charter template. Transports is the working group example and Security is the interest group example, so the author, Priya, reads Security.

**Choosing the path.** Charters are stored in the `modelcontextprotocol/modelcontextprotocol` repository on GitHub. Interest group charters follow the pattern `docs/community/interest-groups/<name>.mdx`, and working group charters follow `docs/community/working-groups/<name>.mdx`. Priya creates her file from the template:

```bash
cp .github/CHARTER_TEMPLATE.mdx docs/community/interest-groups/example.mdx
```

She replaces the placeholders, runs `npm run prep`, pushes, and opens a pull request. Besides the charter file, the pull request adds a navigation entry under Interest Groups in `docs/docs.json` and a line under "Current groups".

**Amending it later.** After the charter is in place, the group decides to reword its scope. Priya handles this as a later change, which means following the "Amending or retiring a group" process. She edits `docs/community/interest-groups/example.mdx` in two places: the scope text, and the charter's Changelog, where she adds a row for the change. Any further amendment will add a row of its own.